Whenever her editor sends a background question, Lucía, a newsroom data journalist, opens a notebook, pastes the question in and reruns the cells. She would prefer one terminal command that takes a question and prints an answer.

Ephemeral mode, Tier 1a of the Claude Cookbook recipe "Hosting your agent", does this for a Python research agent built on the Claude Agent SDK. The container runs the agent once, prints the result and exits, with no server and no state. Once the `research-agent` image is built, she runs:

```bash
docker run --rm --env-file hosting/.env \
  -e PROMPT='What is the Claude Agent SDK, in one paragraph?' \
  research-agent
```

The gitignored file `hosting/.env` supplies `ANTHROPIC_API_KEY`, and the `PROMPT` environment variable carries the question. The recipe's hosting layer defaults to `claude-sonnet-4-6`; setting `MODEL=claude-opus-4-6` in `hosting/.env` switches the model.